# Design note: why some MCP servers in Claude Tag need both a plugin and a credential

Claude Tag sessions run in a cloud sandbox that Anthropic hosts. Any MCP server that Claude uses therefore has to be a remote endpoint at an internet URL. A stdio server on someone's machine, even one packaged as a desktop extension, is out of reach until it is hosted remotely.

For a remote server that takes a sign-in or fixed headers, the **MCP Connector** credential type does the whole job and no plugin is involved. When a server needs any other credential type, an admin uses a plugin, and the work is split between two pieces.

**The plugin handles discovery.** Its `.mcp.json` file points at the server URL, and it tells Claude that the server exists and how to call it. The admin adds the plugin from the organization's library or its skills repository, wherever the server should be available.

**The custom connector handles authentication.** The admin adds one for the MCP server's host in the places where the plugin applies. For example, it might use **OAuth 2.0 client credentials** with **Allowed websites**, the field that lists the hosts the credential is sent to, set to `your-mcp-host.example.com`. This credential is what lets the call leave the sandbox with auth attached.

The location of the `.mcp.json` file matters. Claude Tag loads it because it belongs to an attached plugin. A file with that name committed to a repository that Claude clones is not loaded, so committing one there can't replace the plugin step.